**Q: Our target language typechecks cheaply. In the code-migration skill from Anthropic's Claude Code Migration Kit, I assume Claude will loosen settings.json itself so that compiling folds into translation?**

The folding happens, but Claude doesn't make the edit. Before kicking off translation, the skill tells Claude to check the "referee price", meaning how cheap the target's typecheck is. If it is cheap, Step 4 (compile) dissolves into Step 3 (translate). The skill calls the dissolve edit the human's act at the gate, the sign-off point. Claude asks you to remove the relevant denies from `settings.json` and is told never to edit that file itself.